`/seo-audit`, the search engine optimization skill in Anthropic's marketing plugin, has Claude identify slow-loading pages and their likely causes, and it names three such causes: large images, render-blocking scripts and excessive redirects. The same technical checklist assesses mobile-friendliness through four aspects of a page, which are responsive design, tap targets, font sizes and viewport configuration. The plugin is published in the anthropics/knowledge-work-plugins repository on GitHub.